**What stays the same when Claude's Office add-ins run through Bedrock, Vertex AI, Foundry or a gateway**

Editing a formula, changing a slide, revising document text or asking questions about an open email does not depend on how the user connected. The same is true of reading, searching and triaging an Outlook mailbox and calendar, and of chatting with a spreadsheet, deck or document. An organization that routes inference through a third-party platform gets all of these, just as users who sign in with a Claude account do, in the Claude for M365 add-ins.